Claude Opus 5.6's context window, 1M tokens in size, comes with the model and is not unlocked by a beta header. For Messages API applications that migrate from Claude Opus 4.6 or Claude Opus 4.7, the recommended change is a removal: find any beta header that the code sends to obtain the 1M token window and delete it. Claude Opus 5.6 serves the full window without it.